**`mcp-servers-config.json` in the Java MCP client example**

`mcp-servers-config.json` defines the stdio servers for the Java Spring AI client example of the Model Context Protocol (MCP). Its top-level `mcpServers` object holds an entry named `brave-search`, which gives the `command` to run, its `args`, and an `env` map containing the Brave Search API key. The placeholder is replaced with a real key, which must be kept secure.

```json
{
  "mcpServers": {
    "brave-search": {
      "command": "npx",
      "args": ["-y", "@modelcontextprotocol/server-brave-search@0.6.2"],
      "env": {
        "BRAVE_API_KEY": "<PUT YOUR BRAVE API KEY>"
      }
    }
  }
}
```